Amara's document-review service keeps a long prompt prefix cached. When one model refuses a request, her code resends it to another model, and she expects to pay for building the cache again there.

In the beta Claude Messages API, a refusal may return a `fallback_credit_token` in its `stop_details`. Passing that code in the retry's `fallback_credit_token` body parameter has the retry's cache-creation tokens, for the prefix that was warm on the refused model, billed at the cache-read rate.

```json
{
  "fallback_credit_token": "TOKEN_FROM_STOP_DETAILS"
}
```

Redemption has conditions. The retry must come from the same organization and workspace, carry the same request body (optionally extended by one appended `assistant` message with the partial output), target an eligible fallback model, run on the same platform, and arrive within 5 minutes of the refusal. A mismatch is a 400.